Settings in Claude Tag (Claude in Slack, on Team and Enterprise plans) flow downward from **Slack** to workspaces to channels, and they combine in two ways. Instructions and access accumulate, so a channel keeps what it inherits and gains whatever is set on it directly. The model is swapped, so a model chosen for a workspace or channel takes the place of the inherited one. An admin picks the level to edit, whether **Slack** for everywhere or a single workspace or channel, on the **Channels** tab at `claude.ai/admin-settings/claude-tag`.